**Checklist: collecting the documents that Claude wrote in a claude.ai chat**

An artifact is a structured document that Claude generates inside a chat. Use this list when a Claude Enterprise organization gathers such documents with the Compliance API's Get chat messages endpoint, because the `artifacts` array does not always tell the whole story.

- [ ] **Read `artifacts` on every message.** The array typically appears on assistant messages and lists the versioned documents, for example Markdown or code, that the assistant generated or updated in that response.
- [ ] **Record all four fields of an entry.** They are `id`, `version_id`, `title` and `artifact_type`. A Markdown draft has the `artifact_type` value `text/markdown`.
- [ ] **Group entries by `id`, and count revisions by `version_id`.** When the assistant reworks a document in a later turn of the same chat, the artifact `id` repeats and the `version_id` is new. A draft that shows up three times under one `id` with three `version_id` values is one artifact with three revisions.
- [ ] **Keep each message's `content`.** A report from Claude's Research feature can be absent from `artifacts`. In that case the report's text is in the `content` of the message.
- [ ] **Call List code artifacts separately.** Claude can create a code artifact in a chat, recognizable by the ID prefix `cart_`, and `artifacts` leaves these out. List code artifacts is the endpoint that returns them.
- [ ] **Plan for code artifacts without a chat link.** List code artifacts does not say which chat produced each item, so its results cannot fill in a chat ID for them.